**`thinking_tokens` in Claude Messages API usage**

`thinking_tokens` is a number inside `usage.output_tokens_details` in a response from the Claude Messages API (`POST /v1/messages`). It counts the output tokens that the model generated as internal reasoning, and the count includes the delimiter tokens of the thinking block. Its default is 0 and its minimum is 0. The figure describes the raw reasoning that the model produced, which can be longer than the summarized thinking text in the response body. It may be off from the model's exact generation count by a small number of tokens. The parent object, `output_tokens_details`, can be null.